**Q: Could we fetch application tokens for ten EFS customers on Monday and do the profile linking later in the week, once our admin is back?**

No, the tokens won't last that long. For Enterprise Frontier Safeguards (EFS) on Amazon Bedrock, the project's application token is good for about an hour, so request it when the Organization Admin's credential is available for the link. Get a new token for each end customer's Bedrock project with the AWS CLI:

```bash
aws bedrock start-trusted-access-program-project-application \
  --program-identifier anthropic-efs \
  --project-identifier "$PROJECT_ID" \
  --region us-east-1
```

Take `applicationToken` from the response and store it, for example in the `APPLICATION_TOKEN` environment variable. Then use it within that hour to link the project to the user profile, the record that identifies the end customer to Anthropic.